**Q: We have months of logs from our Claude application. My plan is to average the token counts in them to predict what a full eval will cost. Is that the best approach?**

Use a pilot instead. A pilot is a small run of the eval itself, and it is the recommended basis for the estimate, ahead of a survey of historical logs. The procedure has three steps. Run the pilot through your eval runner, read `usage` from the results to see the tokens actually consumed, and multiply up to the size of the full run. Since a pilot makes paid calls, get an explicit OK from whoever owns the eval before you start it. Your number then rests on a measurement of the thing you are about to pay for.